**Q: How precise is the location my Claude widget gets, and who sees it? Oddly, the prompt popped up on a widget that has nothing to do with location.**

That prompt is expected: iOS asks for location access once for Claude widgets, and the request may land on a widget that doesn't use location.

For custom widgets in Claude for iOS (beta on Pro, Max, and Ultra), location is rounded to about one kilometer by default. To give a widget your precise position, turn on Exact location on that widget's page. A widget that uses location can send it to Claude and to the sites you allowed, and it can do so even while the Claude app is closed.